**/call Me: a plugin that reaches the user by phone**

/call Me is a plugin listed in the Claude marketplace. Its purpose is to let Claude get in touch with the person it is working for through that person's phone. When Claude needs the user, it can place a call or send a text, and the phone can be either an iPhone or an Android device. The exchange runs in both directions: whatever the user says on the call, or types in a reply, comes back into the session. The plugin has one stated prerequisite, which is the /call-me app.

The marketplace listing also describes what the plugin runs. There are three kinds of machinery: a local MCP (Model Context Protocol) server, hooks, and background monitors. A hook is a piece of the plugin that runs when a particular event occurs, such as the start of a session. Among the items that the plugin includes is a component named Callme, which the listing marks as "Runs on your computer".

Two further details concern storage and network traffic. The plugin keeps its files in the directory `~/.aiphone`. As for outside connections, the listing states that the plugin "contacts only callmemcp.com", so that domain is the single destination that the listing names.